Four skills cover four jobs in one Claude marketplace plugin: uploading documents, retrieving durable context before substantial work, saving short durable items such as preferences and decisions, and reusing Recipes before a task. In that order, the skills are called document, recall, remember and workflow, and the plugin that includes them is CoSens.